**On-call runbook: responding to Security posture attestation alerts**

Use this runbook when your security information and event management (SIEM) system raises an alert from an `org_security_control_attestation_updated` activity stored from the Compliance API Activity Feed. Find the condition that matched and act on it.

**`status == "control_failed" AND actor.type != "system_actor"`**
Someone attested to a security control as Failed. Make sure that a person follows up on the control. Automatic changes such as a lapse keep the `status` without being a new attestation, and the actor clause filters them out.

**`status == "accepted_risk" AND actor.type != "system_actor"`**
Someone accepted the risk of not meeting a control. Route the decision to a second person for review. Here too, an automatic change that merely carries the old status is left out, because it is not an acceptance.

**`action == "lapsed"`**
An attestation ended automatically. Do not read this as an expired end date: it is not caused by `review_date` passing. The control's check result or its current value differs from the one the attestation was saved on. Review the named control, and expect that the activity may have come late.

**Burst by one person**

```sql
type == "org_security_control_attestation_updated"
AND actor.type == "user_actor"
| group by organization_uuid, actor.user_id over a sliding 1 hour of created_at
| where count(distinct id) >= 10
```

One user made more attestation changes in a short time than the rule treats as usual. The `actor.user_id` of the group identifies who. If this alert keeps firing on normal work, revisit the numbers: 10 changes and 1 hour are examples, and both should come from your organization's own activity.